Dev leads a Claude Enterprise rollout at a hotel chain. His groups for front desk, revenue, marketing and engineering now exist, and his draft plan has one line for next week: turn everything on for everybody.

That line skips the real work of Access, the second of the five deployment decisions for Claude Enterprise, which comes after groups are created. Access means deciding which groups get which surfaces, and when. A surface is a place where members use Claude, such as Claude chat, Claude Cowork or Claude Code. The aim is for a surface to reach a group when the rollout strategy calls for it, rather than switching everything on at once.

Dev replaces the line with a schedule, group by group. He grants Claude chat to all four groups at launch and gives Claude Code to engineering, whose daily work is writing code.